How much is a faster first request after an idle period worth paying for? A Claude API developer using prompt caching has to answer that, because every way of covering the gap shows up on the bill. The options are pre-warming the cache, choosing a longer cache duration (known as the TTL), and using keep-alives. Writing down the cost of each alongside its measured saving in seconds makes the tradeoff visible before one is chosen.